Two editors at a publishing house have been waiting on a connector for weeks. Their administrator, Ines, tries to approve it by script, receives a `400` with `connector_unavailable`, and considers asking an owner to switch it on by hand.

An owner cannot help here. Approve Connector Request in the Claude Admin API returns this code when the organization has no Connector for the listing and the connector cannot be enabled in claude.ai either. That happens, for example, when the connector directory no longer lists it or does not offer it to the organization.

The right step for Ines is to deny the Connector Request, the object that gathers the editors' requests, so that the members waiting on it are answered. The Connectors API is a beta limited to Claude Enterprise organizations; it excludes Claude Platform (Claude Console) organizations and those with HIPAA readiness enabled.